An "export this chat" button is planned for a database migration assistant. The first Go draft writes every piece of each Claude reply into a downloadable file. The assistant runs with compaction, a Claude API beta enabled by `compact-2026-01-12`, so one kind of content needs different handling.

When compaction happens, the response from `client.Beta.Messages.New` can include a block of type `anthropic.BetaCompactionBlock`. The summary in it can hold secrets and must stay out of logs and out of anything users see, which includes the export file. In the Anthropic Go SDK, a type assertion on `block.AsAny()` identifies the block during the loop over `resp.Content`:

```go
for _, block := range resp.Content {
    if _, ok := block.AsAny().(anthropic.BetaCompactionBlock); ok {
        continue // leave the summary out
    }
    // write the block to the export
}
```

The blank identifier discards the block's value, so the summary is never read.